Building a desktop MCP (Model Context Protocol) client, Wei wanted a travel-planning server to benefit from tools that other connected servers offer, without that server having to request them.

SEP-1577, Sampling With Tools, created 2025-09-30, noted that a client could do this in its own sampling agentic loop with technically no spec change. The end user would allowlist tools from other servers, for example in a tool picker shown during sampling approval, with the requesting server's own tools switched on by default. The SEP listed this among follow-ups and warned of high potential for privacy leaks or abuse, possibly needing a classifier. Its example: a user who mistakenly approves delegating Gmail MCP tools hands the server their private emails through sampling. Wei should design the approval screen with that mistake in mind.